**Q: My editor autocompleted `import httpx` while I was wiring up a custom transport for our Claude client in Python. It type-checks in my head, so why would that be wrong?**

Because the `anthropic` package no longer runs on that library. Since version 1.0, the Anthropic Python SDK is built on `httpx2`. An object from the `httpx` package, whether a timeout, client, transport or limits object, is either rejected or fails at request time. The second outcome means that a bad object may go unnoticed until a call is actually made.

Build HTTP-layer objects from `httpx2`, aliasing the import to keep the familiar name:

```python
import anthropic
import httpx2 as httpx

client = anthropic.Anthropic(
    timeout=httpx.Timeout(60.0, read=5.0, write=10.0, connect=2.0),
)
```

For a whole custom HTTP client, use the SDK's `DefaultHttpxClient` or `DefaultAsyncHttpxClient` rather than a raw `httpx2.Client`, so the default timeouts and connection limits are preserved.